**Validating access tokens that aren't signed JWTs**

Not every authorization server hands out signed JWTs, yet a Model Context Protocol (MCP) server still has to validate each access token before processing a request. For other formats, validation has to happen another way, with a vendor SDK and an introspection endpoint being two options. The official MCP authorization example servers (TypeScript, Python and C#, each protecting an `add` tool) don't cover that case, since they depend on one token format: the signed JWT access token.